content-editorial-calendar belongs to the 16 Agent Skills in the Content Writer Skills - Automations.app plugin for Claude. It builds an editorial calendar intended to be useful and sustainable. The calendar it produces includes content roles, audience needs, dependencies, review owners and measurement checkpoints, as described in the plugin's listing in the Claude marketplace.